**Adding co-hosts to a Zoom meeting in code**

Timing matters when assigning co-hosts: the Meeting Automation guide in the partner-built Zoom plugin for Claude notes that this has to happen before the meeting begins. Its method takes an array of email addresses, joins them into one string with semicolons as separators, and sends a `PATCH` to `/v2/meetings/{meetingId}`. The request body turns on `alternative_hosts_email_notification` and places the joined emails in `settings.alternative_hosts`:

```javascript
{
  settings: {
    alternative_hosts: emails.join(';'),
    alternative_hosts_email_notification: true
  }
}
```